A Python programmer building a Model Context Protocol (MCP) server works with a library shaped by Python's own conventions, and a C# programmer works with one shaped by those of C#. This is how the official MCP SDKs are designed: every one of them adheres to its language's idioms and best practices. Someone moving from one MCP SDK to another should therefore read the examples for the new language.